"Who actually deletes these?" a new hire asks while taking over a plant identification app that calls Claude. She sees encrypted files from Anthropic aging out of the team's Google Cloud Storage bucket, finds no deletion job in the codebase, and assumes that Anthropic reaches in to remove them.

The bucket does the work. It serves as customer-owned storage for Enterprise Frontier Safeguards (EFS), a beta feature, and the files are Sealed Safety Data: prompts, responses, and model reasoning that Anthropic encrypts in its own format. In Google Cloud Storage, the bucket's own lifecycle rules delete each object of Sealed Safety Data after it's 28 days old, and they permanently remove it at least a day later. To understand the deletions, she should look at the lifecycle rules on the bucket.